**I'm setting up a Managed Agents vault credential and want a say in which part of an outgoing request the secret can land in. What controls that?**

The `BetaManagedAgentsInjectionLocationParams` object in the beta Claude API for vaults controls it. An injection location is a part of the outbound request where the credential's secret value may be substituted for a placeholder. The object has two fields, and both are optional booleans.

The `body` field substitutes the secret when the placeholder appears in the request body. The `header` field substitutes it when the placeholder appears in a request header value. An object that enables headers and disables the body looks like this:

```json
{
  "body": false,
  "header": true
}
```